Guests at a small hotel chat with a concierge bot, and the owner's first test is simple: introduce yourself, then ask the bot who you are.

The Claude Messages API is stateless, so, unless a message thread is used, the app keeps the history and resends it. With the Anthropic Python SDK, that means one `messages` list and three steps per turn: append the user's text, send the whole list, append the reply.

```python
import anthropic

client = anthropic.Anthropic()
messages = []

def send(user_message):
    messages.append({"role": "user", "content": user_message})
    response = client.messages.create(
        model="claude-opus-5-6",
        max_tokens=16000,
        system="You are a hotel concierge.",
        messages=messages,
    )
    assistant_message = next(
        (b.text for b in response.content if b.type == "text"), ""
    )
    messages.append({"role": "assistant", "content": assistant_message})
    return assistant_message

send("My name is Alice.")
send("What's my name?")
```

The second request contains the first exchange, so Claude Opus 5.6 can answer "Alice".